**Logging the specific code behind a 403 on a certificate upload**

Nikolai's deployment pipeline logs only "403" when it fails to upload a CA certificate for an MCP tunnel. He wants the log to capture the more specific error.

Create Tunnel Certificate on the Claude Admin API (`POST /v1/organizations/tunnels/{tunnel_id}/certificates`) can return the error code `sandbox_egress_restricted` with HTTP status 403. The code is the value of `error.details.error_code` in the response body. In Python, working from the parsed JSON body:

```python
code = body.get("error", {}).get("details", {}).get("error_code")
if code == "sandbox_egress_restricted":
    print("403:", code)
```

The endpoint can also return the general HTTP errors, so Nikolai keeps a fallback branch for those. It is in beta, requiring `anthropic-beta: mcp-tunnels-2026-05-19`, and deprecated: `/v1/tunnels` on the Claude API supersedes it, and it will be removed after a migration window.